The runner returned by `client.Beta.Messages.NewToolRunnerStreaming`, the beta streaming tool runner in the Claude API Go SDK, executes Claude's tool calls but does not compare a tool's input with that tool's schema. This gap matters for any runner tool that has `EagerInputStreaming` set. For such a tool, the handler, meaning the Go code that runs when Claude calls the tool, should check its input before acting on it, since no schema validation happens in the runner.